**Is the tunnel's OAuth override a Helm value?**

*I've searched our chart values for somewhere to enable Tunnel OAuth configuration and found nothing. Which key is it?*

It's a connector setting in claude.ai, and an Owner of your Claude Enterprise organization turns it on while adding the MCP server's connector. At **Organization settings > Connectors**:

1. Remove the server's existing connector, if there is one. Each member then has to connect again.
2. Click **Add** or **Add connector**, pick the custom connector option, and choose **Web** if asked for a type.
3. Enter the URL, name, and authentication settings.
4. Open **Advanced** if the dialog shows it. With **Sign-in method** set to OAuth, the setting is under **OAuth client**.

The authorization server's tunnel route does go in your chart values, under `gateway.config.routes`.